**Two reference files in tax-season-organizer: math and structure**

The tax-season-organizer skill in Anthropic's small-business plugin keeps its calculations in `reference/calculation-assumptions.md`. That file holds the full tax math, the 2025 bracket table, a walkthrough of self-employment (SE) tax, the year-to-date (YTD) versus annualized treatment, and missed quarters. A second file, `reference/output-formats.md`, sets the document structure for both deliverables: the quarterly summary and the 1099 package.